**`vpcId`, `agentCoreRoleName`, `githubActionsUserName` and `agentRuntimeId`**

These four CDK context variables belong to the stack in Anthropic's archived `riv2025-long-horizon-coding-agent-demo` and are passed with `--context key=value`. `vpcId` selects an existing VPC; without it a new VPC is created. `agentCoreRoleName` names an existing IAM role for AgentCore (AWS Bedrock AgentCore), and `githubActionsUserName` names an existing IAM user for GitHub Actions. Neither of those two has a default. `agentRuntimeId` supplies the AgentCore runtime ID for log group config and defaults to the placeholder `YOUR_AGENT_RUNTIME_ID`.